Structured outputs, which make responses on Claude Platform follow a schema, work with thirteen model IDs across the Opus, Sonnet and Haiku families.

- Opus: `claude-opus-5-6`, `claude-opus-5-5`, `claude-opus-5`, `claude-opus-4-8`, `claude-opus-4-7`, `claude-opus-4-6` and `claude-opus-4-5-20251101`.
- Sonnet: `claude-sonnet-5-6`, `claude-sonnet-5-5`, `claude-sonnet-5` and `claude-sonnet-4-6`.
- Haiku: `claude-haiku-5-5` and `claude-haiku-4-5-20251001`.

These three families are not the whole list, since several Fable and Mythos models are supported too.